**Q: When does the Agent SDK purge old sessions from my store? I'd like to know the default expiry.**

There is no default expiry, because the Claude Agent SDK never removes anything from a `SessionStore` on its own initiative. A `SessionStore` is the adapter you write to mirror transcripts into an object store, key-value store, or database, and retention belongs to that adapter.

You have two ways to handle it. Either configure the expiry or lifecycle mechanism that your backend offers, or run a scheduled cleanup job. Choose the period according to whatever compliance requirements apply to you. Unless you set up one of these or delete sessions yourself, mirrored transcripts stay in the store.